Adjacent thinking blocks, meaning those with no other block between them in an assistant turn, are checked together by the Claude API's preserved-thinking check, which verifies thinking blocks replayed in a conversation's history. A client that leaves thinking out of the history should treat such a group as one unit: omit all of its blocks or omit none. If a turn begins with two consecutive thinking blocks, both stay or both go.